**Q: What basic details identify a case in `/matter-intake`, and are there fixed choices?**

Identification is the first step of the `/matter-intake` skill in Anthropic's litigation-legal plugin, and it records five items. The first two are the matter name as commonly referenced (the skill's example is "Acme v. Us 2026") and the counterparty. Two more come from fixed lists. The matter type is one of `contract | employment | ip | regulatory | investigation | product | other`, and our role is one of `plaintiff | defendant | claimant | respondent | investigated`. The fifth item is the jurisdiction, which can be a court, an arbitration forum or a regulatory body.